Lucas organizes outdoor weddings in California and Texas and occasionally one in Portugal. A friend who knows Kotlin offers to let him ask Claude about weather directly, and Lucas wants to know what it will cover.

The Kotlin weather server from the Model Context Protocol (MCP) "Build an MCP server" tutorial exposes two tools, which are functions the LLM can call with user approval. `get_alerts` takes one required string, `state`, a two-letter US state code such as CA or NY. `get_forecast` takes two required numbers, `latitude` and `longitude`.

Because the data comes from the National Weather Service (NWS) API, forecasts work only for US locations, so the Portugal wedding is out of reach. This server uses MCP protocol version 2025-11-25. Clients that support that version can connect, while clients supporting only 2026-07-28 cannot.